**Our weekly job checks Anthropic's Access Transparency log in a throwaway container and saves nothing. It passes every time. Good enough?**

Two things need fixing. First, persist the last checkpoint you verified somewhere durable. A checkpoint is the signed statement that commits to everything in the transparency log (beta) so far. With no earlier one to compare against, a passing run tells you only that the log is consistent today. With a saved checkpoint, you can say it has been consistent since you started watching, because a consistency proof shows that the newer checkpoint only extends the one you kept.

Second, weekly is too infrequent. Run verification at least once a day. An hourly schedule is reasonable.